**New to Claude Managed Agents. Where do settings like speed and effort go when I create an agent?**

They go inside `model`. On agent create (`client.beta.agents.create`, beta), `model` accepts either a bare string or a full config object. The bare string uses `standard` speed. The object takes `speed`, `effort` and `inference_geo` alongside `id`. These are all valid values in Python:

```python
model="claude-opus-5-6"
model={"id": "claude-opus-5-5", "speed": "fast"}
model={"id": "claude-opus-5-6", "effort": "high"}
model={"id": "claude-opus-5-6", "inference_geo": "us"}
```

`effort` sets the effort level, and `inference_geo` pins the geography that serves the agent's model requests. Fast speed is limited in Managed Agents to Claude Opus 5.5 (Claude API and Claude Models on Google Cloud (Anthropic managed)) and Claude Opus 5 (Claude API only).